**Q: Getting `503` with `X-Proxy-Error: too-many-tunnels` from srt. Cause?**

You reached `network.tlsTerminate.maxTunnels`, the cap in Anthropic Sandbox Runtime (srt) on CONNECT tunnels that are TLS-terminated at once. It is an integer from 1 to 65536, default 256. Past the cap a CONNECT gets that `503`, and the refusal is recorded as a violation, once per command until half the slots are free again.

A tunnel holds its slot from its CONNECT until it closes, so idle keep-alive tunnels count. The slot is taken before the client's first bytes are seen, so at the cap a non-TLS CONNECT such as SSH to a host that would be terminated is refused too. Hosts in `excludeDomains` do not count.